**Getting more than a summary from quarterly numbers**

Running a small subscription business, Oskar sends his quarterly figures to Claude through the Messages API and gets back a general recap with little to act on. Giving Claude a role through a system prompt addresses this. In the Messages API, the system prompt is supplied in the `system` parameter of the request, and Oskar could use it to cast Claude as a finance executive for his company.

A reference answer in the evaluation set of the July 2024 Claude Cookbook guide "Retrieval augmented generation", dating from the Claude 3 era, supports the approach. It says a role-based system prompt produces a more detailed, structured and actionable financial analysis than prompting with no specific role. An answer from Claude 3 Haiku that the guide's judge accepted gave examples of the difference, including flagging CAC concerns and offering strategic recommendations.